EFS, short for Enterprise Frontier Safeguards, comes with terms (the EFS and Enterprise Data Controls terms) whose acceptance enables the Compliance API for a Claude Console organization linked under a Claude Enterprise parent. Recording of that organization's activity starts as a result. Neither the parent nor the other linked organizations are affected. The accepting organization cannot disable the API itself, and its Compliance page in the Claude Console (`platform.claude.com/data-controls/compliance`) shows the **Compliance API** toggle locked on.